Design system drift review is a Claude Cowork use case for design teams, listed at about 15 minutes. In it, Claude compares shipped screens and open pull requests (PRs) with the team's design system and flags each place where they depart from it. That departure is called drift: a screen or code change that no longer matches the system's tokens, components, spacing or interaction patterns. The output is a drift report that lists the findings.